**Code review: a long-output request in the Anthropic Python SDK**

A batch script asked `claude-opus-5-6` for a long analysis through the Claude Messages API. The submitted version called `client.messages.create()` with `max_tokens=128000`, and its author noted that streaming seemed unnecessary because nobody watches the output being written.

**Reviewer comment 1.** For requests with large `max_tokens` values, the SDK requires streaming to avoid HTTP timeouts. Streaming is needed here even though there is no live display.

**Reviewer comment 2.** Switching does not mean writing an event handler. The SDK can stream internally and still return a full `Message`, the same object that `client.messages.create()` gives back, so the code that reads the result can stay as it is.

The revised version:

```python
import anthropic

client = anthropic.Anthropic()

with client.messages.stream(
    max_tokens=128000,
    messages=[{"role": "user", "content": "Write a detailed analysis..."}],
    model="claude-opus-5-6",
) as stream:
    message = stream.get_final_message()

for block in message.content:
    if block.type == "text":
        print(block.text)
```

**Reviewer comment 3.** The two calls divide the work. `.stream()` holds the HTTP connection open with server-sent events, and `stream.get_final_message()` collects those events into the finished `Message`. The final loop reads `block.text` only from blocks whose `type` is `"text"`.

**Reviewer comment 4.** The team's Go port should pair `.NewStreaming()` with `message.Accumulate()`. The Java port should pair `.createStreaming()` with `MessageAccumulator`. A TypeScript version would use `.stream()` with `stream.finalMessage()`.